**Fixing a saved shell command after upgrading `ant`**

A terminal alias or saved snippet that fetched Claude's model list with a beta header needs one edit for API version `2026-10-21`. The flag `--beta` and its value stay as they were. What changes is the command group, because `ant models` commands don't take `--beta` any more, and `ant beta:models` does.

```bash
# Before
ant models list --beta "$BETA"

# After
ant beta:models list --beta "$BETA"
```